**One of our services runs out of context window, and another depends on cache hits. Should they treat earlier thinking blocks the same way?**

Probably not, because the two goals pull in opposite directions. Thinking block clearing is the `clear_thinking_20251015` strategy of Claude API context editing, in beta under the header `context-management-2025-06-27`. Thinking blocks that stay in context leave the prompt cache intact, which allows cache hits and lowers input token costs. Blocks that are cleared free up room, but the cache is invalidated at the point where the clearing happens. The strategy's `keep` parameter is where you choose. For the cache-dependent service, `"keep": "all"` retains every block. For the space-constrained one, a value such as `{"type": "thinking_turns", "value": 2}` retains thinking only from recent turns.